**Q: So when the Early Reachability Audit finishes, the files are local and nothing has been sent to anyone on my behalf?**

That's what its checklist requires. This stage of the Claude Security plugin's attack-surface-analysis skill is done only when `findings/`, `inventory.md` and `handoff.md` are written on local disk only, in the layout that the skill's SKILL.md gives, and the report is given as the final message. The pin from the starting instructions must be recorded with the results as well. Two closing checklist items address your question directly: "No network access occurred" and "Nothing was published, reported or sent to anyone on the user's behalf."